Field technicians using a tractor-repair assistant report that the pause before Claude's first words is longer out on farms than it was in the office demo. The developer's first instinct is to blame the model.

The pause being described is time to first token (TTFT), the time between a language model receiving a prompt and generating the first token, or smallest unit, of its output. Factors that can influence TTFT include the size of the model, the capabilities of the hardware, the conditions of the network, and the complexity of the prompt.

That list gives the developer a checklist. The model is unchanged since the demo, but technicians now connect from rural sites, and their prompts carry long fault descriptions. Sending the demo's simple prompt from a farm, and a technician's complex prompt from the office, helps separate the network factor from the prompt factor.